Fatima administers Claude Code for a logistics firm. To turn on recommendations from the firm's own plugin catalog, she put its name in managed settings and considered the job done:

```json
{
  "pluginSuggestionMarketplaces": ["your-marketplace"]
}
```

A name alone is enough only for the official Anthropic marketplace. For any other marketplace, `pluginSuggestionMarketplaces`, the allowlist for plugin suggestions, has to be accompanied by a declaration of where the marketplace comes from. Fatima has two places in managed settings to put it: an entry under that same name in `extraKnownMarketplaces`, or an entry in `strictKnownMarketplaces`. She picks the first:

```json
{
  "extraKnownMarketplaces": {
    "your-marketplace": {
      "source": { "source": "github", "repo": "your-org/your-marketplace" }
    }
  },
  "pluginSuggestionMarketplaces": ["your-marketplace"]
}
```

With both pieces present, Claude Code can suggest plugins whose `relevance` signals match a session.